Elena's team commits a release-notes plugin to the repository under `.claude/skills/`. It works as expected for everyone but her: her terminal sessions of Claude Code produce notes in an older format. Months ago she had prototyped the same plugin in her home folder and forgotten about it.

Both copies are skills-directory plugins, the kind Claude Code picks up from `~/.claude/skills/` or from a project's `.claude/skills/`. When two of them share a manifest name, the copy under `~/.claude/skills/` loads and the project's copy isn't loaded. Claude Code shows a row that says which path shadowed the project copy, and in Elena's case it points at her old prototype.

The project folder does not override the personal one here. As long as Elena's enabled home copy carries the same manifest name, it is the one that loads.